Two maintainers of a genealogy website disagree about their new Claude account login. One thinks the extra secret-and-hash step is optional for a server-rendered site. The other has pasted the secret itself into the redirect link.

Neither approach fits Sign in with Claude, which is in beta and can change. Proof Key for Code Exchange (PKCE) with the `S256` method is required. The back end creates a random code verifier, and only its `S256` hash, the code challenge, goes into the authorization URL:

```python
import secrets
from authlib.oauth2.rfc7636 import create_s256_code_challenge

code_verifier = secrets.token_urlsafe(64)
code_challenge = create_s256_code_challenge(code_verifier)
```

With this Python code, the URL carries `code_challenge` and `code_challenge_method=S256`. The verifier stays out of the URL and is stored with the user's browser session. The back end sends it to `auth.claude.com` later, together with the one-time code, when it exchanges that code for an ID token.